The `storage`, `cmek` and `human_review_exemption` feature statuses on a user profile show the progress of a customer who applies to Anthropic for Enterprise Frontier Safeguards (EFS). The platform retrieves the profile on a schedule with the Claude API:

```
GET /v1/user_profiles/{id}
```

All three statuses turn `active` after Anthropic approves the customer and the customer accepts the EFS terms in the Verification Portal. A decline might not appear in the response, so the platform asks the customer about the state of their application.